Three developers at a farm-equipment dealer all say they are "using Haiku on Amazon", yet each has a different model string in their code, and they are arguing over which one is the typo. Their parts-lookup service runs entirely on AWS.

All three can be right, because Claude Haiku 5.5 is offered on AWS in three ways, each with its own model ID:

| Platform | Model ID |
| :---- | :---- |
| Amazon Bedrock | `anthropic.claude-haiku-5-5` |
| Amazon Bedrock (bedrock-runtime) | `global.anthropic.claude-haiku-5-5` |
| Claude Platform on AWS | `claude-haiku-5-5` |

The team should first settle which of the three offerings a given service calls, then use the ID from that row. Claude Platform on AWS uses the same plain ID as the Claude API, while Amazon Bedrock adds `anthropic.` and bedrock-runtime adds `global.anthropic.` in front.